**Making a memory deletion conditional on its content hash (Amazon Bedrock)**

A developer may want a memory removed from a memory store only while its content hash still has a known value. The beta Delete a Memory endpoint of the Claude API on Amazon Bedrock supports this check. The request carries the hash in its query string as 64 hexadecimal characters in lowercase, and the delete goes ahead only when the memory's current `content_sha256` is equal to it. Otherwise the call fails with status 409 and the memory stays. The optional query parameter that carries the hash is `expected_content_sha256`.